**Q: I figured OpenTelemetry traces from Claude Managed Agents would just flow out automatically with no setup, same as everything else on the Claude Platform. Is that how it works?**

Not for Managed Agents. Setup depends on where the traces come from. Claude Managed Agents and the Messages API both need a destination configured in the Claude Console before they export OpenTelemetry traces to your observability tool. Anthropic SDKs are the ones that export traces automatically. Anthropic described this split on October 14, 2026, when OpenTelemetry traces on the Claude Platform were available in public beta.